An hour into drafting a grant application with a Claude agent, a community theatre's treasurer receives the updated budget sheet. The app's only option so far is a "start over" button that opens a fresh session.

Claude Managed Agents (beta) can attach a file to a session that is already open. With the Anthropic Java SDK, upload the sheet through `client.beta().files().upload(...)`, then add it as a resource:

```java
import com.anthropic.models.beta.sessions.BetaManagedAgentsFileResourceParams;
import com.anthropic.models.beta.sessions.resources.ResourceAddParams;

var resource = client.beta().sessions().resources().add(session.id(), ResourceAddParams.builder()
    .betaManagedAgentsFileResourceParams(BetaManagedAgentsFileResourceParams.builder()
        .fileId(file.id())
        .build())
    .build());
System.out.println(resource.id()); // "sesrsc_01ABC..."
```

The first argument is the ID of the running session, so no new session is created. The inner params can be built with nothing but `.fileId(file.id())`. The returned `resource.id()` is worth storing, since it is the ID used to detach the sheet later with `resources().delete(...)`.